A declined Claude API request reports more than the fact that it stopped: the response carries a category and an explanation in structured form. Go code using the Claude Go SDK finds them at `resp.StopDetails.Category` and `resp.StopDetails.Explanation`. The signal that they are there to read is a `resp.StopReason` equal to `anthropic.StopReasonRefusal`, so the read belongs inside that condition.

```go
resp, err := client.Messages.New(context.Background(), params)
if err != nil {
    log.Fatal(err)
}
if resp.StopReason == anthropic.StopReasonRefusal {
    fmt.Println("Category:", resp.StopDetails.Category)
    fmt.Println("Explanation:", resp.StopDetails.Explanation)
}
```